A campaign operations planner needs a sense of volume: how much material can an AI agent turn out, and where does it land? Cox Communications gives concrete numbers for CAMI (Content and Audience Mapping Intelligent assistant), the marketing agent through which its B2B marketing team runs campaigns. According to the June 29, 2026 Claude case study, a single campaign can produce roughly 32 pieces spanning marketing content and sales collateral. All of it flows into Salesforce, for 50-100 campaigns annually. The case study also reports an effect. The personalized content began lifting conversion where Cox's earlier broad approach had stalled, and it began getting campaigns to market faster.